**Output tokens are the pricey part. Won't every cache refresh ping on Claude Fable 5.2 generate a reply that I get charged for?**

It won't, provided the ping sets `max_tokens: 0`. A keep-alive is the previous request sent again during idle time so that its prompt cache entry doesn't expire. With `max_tokens: 0`, it produces no output tokens, so nothing is billed on the output side. What the request does is read the cached prefix, which resets the entry's timer, and that read is the only charge. On Claude Fable 5.2, Claude Fable 5.1, Claude Mythos 5.2 and Claude Mythos 5.1, reads cost 0.025x the base input price. Send the ping with `stream` off, and time it shortly before the entry would expire.